Mateo, a freelance illustrator, opens a storyboarding app that offers to charge its Claude usage to his own Anthropic account. He has never had a Claude account and wonders whether he qualifies.

The option is linked billing, a beta feature that links a Claude Console organization to a third-party app. He doesn't need to prepare an account beforehand: a Claude account and a Claude Console organization can be created for free during the linking process. He should add credits before the app makes requests.

Two conditions apply to everyone. The organization must be billed directly by Anthropic, and only a user with the Admin or Billing role in it can approve the connection. If Mateo later joins a studio's organization without one of those roles, he would have to pass the request to someone there who has one.